**Client-side managed settings for a Claude apps gateway**

Claude Code's client-side managed settings are how a developer machine gets pointed at a Claude apps gateway, the service an organization runs with `claude gateway` to handle developer sign-in, inference routing, policies and telemetry. An administrator places the login keys, `forceLoginMethod` and `forceLoginGatewayUrl`, in managed settings on each machine. The gateway delivers other settings through its own policies, but it has no way to push these login keys, since they are what tell Claude Code where the gateway is in the first place.